# Comment watching and permission modes in Claude Code

Starting with v2.1.228, Claude Code begins watching an artifact for comments once a session has published it. (An artifact is an interactive page that Claude Code publishes to claude.ai.) The watch removes a manual step: a comment you send to Claude arrives in the session right away, and Claude can read the thread and respond without a prompt from you in the terminal.

A comment counts as sent to Claude when it is posted with the **Send to Claude** checkbox selected or when it mentions `@claude`. Either one activates the thread, and only people with edit access to the artifact can do it.

What happens next depends on the session's permission mode, the setting that governs which actions need your approval. There are three outcomes.

In a mode that lets Claude post the reply without asking, Claude reads the thread and replies on its own.

When the session is outside plan mode but posting would need approval, Claude Code shows `Comments are waiting on Artifact: <name>`. Two approval requests follow, the first for reading the thread and the second for posting the reply. A later comment may arrive without a notice, in which case you ask Claude to read and reply.

Plan mode pauses replies entirely. The same `Comments are waiting on Artifact: <name>` notice appears, though not necessarily for every comment. Claude stays silent until two things have happened: you have left plan mode, and you have asked Claude to read and reply.